Greta, a technical writer, is assembling a cheat sheet for support staff who are new to Claude Code. It lists the things typed with a leading slash, such as `/config`, `/teleport` and `/schedule`. Her draft heading comes from an older video tutorial, and she wants it to match the wording that readers will meet in the product.

The heading she needs is simply "Commands". Claude Code used to call these slash commands, and the word "slash" has been dropped from the product copy. The entries themselves are still written with the slash, so `/config` on her sheet stays `/config`.

Greta retitles the section and adds a one-line note that "slash commands" is the earlier term, since her readers may see it in older docs, blog posts and community content. For searching the Claude Code docs, she recommends "commands".